Tiniest Cloud is a plugin that appears in the Claude marketplace on claude.com. Its listing says that the plugin lets a user build apps, websites, dashboards and reports without a limit on how many, and put them online from within Claude. The listing describes this hosting as free and secure, and says the work happens through the Tiniest Cloud connector, which is one of the items included in the plugin.